**Q: Garvan adopted Claude across the whole institute, so presumably its leadership expects to need fewer people?**

Its Chief Scientific Officer said she didn't expect that. When Anthropic raised the common concern that AI will shrink research teams, Professor Sarah Kummerfeld of the Garvan Institute of Medical Research answered, "I don't see our workforce shrinking."

Her expectation was that the nature of the work will change. She said menial tasks can be handled by AI agents, and that the roles doing those tasks will shift into much more high-level thinking roles. This was her forecast for Garvan's own workforce at the time of the interview.